**Keeping the latest turns verbatim through compaction**

Some applications want the most recent exchange to survive automatic summarization with its exact wording. On the Claude API, threshold compaction (beta header `compact-2026-01-12`) supports this in two steps. First, have the request pause once compaction happens. Second, place the recent turns after the `compaction` block, which contains the summary, and continue the conversation with another request. The pause is switched on by the `pause_after_compaction` flag, shown here as a Python value for `context_management`:

```python
context_management = {
    "edits": [{"type": "compact_20260112", "pause_after_compaction": True}]
}
```